Messages, Files and Managed Agents are examples of Claude Platform APIs that call Claude, and the key that works with them is the Developer API key. Managing an organization or reporting on it goes through a separate group, which includes the Compliance API and the Admin API, and that group takes an Admin API key. Using the admin kind to send Claude a message doesn't work, because it has no ability to call Claude.